**My EFS bucket's roles don't use fixed names, yet it's refused under Safety Case and Transcript storage. What now?**

Read the failed checks that the Claude Console lists, correct those items, and save the workspace once more. This applies to Enterprise Frontier Safeguards (EFS, in beta) buckets on Amazon S3 whose roles lack fixed names like `anthropic-efs-ingest`. Some outcomes need your Anthropic account team instead. Reach out when the message says the bucket can't store Cases and transcripts, or when it says storage can't be attached for transcripts yet. Do the same if the lone failed check opens with "Another organization's External Storage".